The `draft-announcement` command of the partner-built Slack plugin places a review step between writing an announcement and saving it. Claude is instructed to present the composed text to the user and to offer adjustments to tone, length or formatting. Creating the draft in Slack comes afterwards and is conditional: the command allows that step once the user approves the text.